An engineer wants a code-review bot that starts a Claude Managed Agents session whenever someone pushes to a GitHub repository. He is searching for the special format Anthropic must expect for the incoming GitHub notification and cannot find one.

No such format exists, because direction matters. Managed Agents webhooks run from Anthropic to you: they are POSTs that report changes in session and vault state. A notification from a third party to you that triggers a session is ordinary application code on your side, with no Anthropic-specific wire format.

The bot therefore has two separate pieces. The first is a route that receives GitHub's push notification and calls `sessions.create()` to start the session. The second, if he wants to hear when the session goes idle, is an HTTPS endpoint registered in the Console under Manage -> Webhooks and subscribed to `session.status_idled`. Only the second piece is a Managed Agents webhook.